A findings table, suggested disclosures and a clean redraft are what an advisor receives after pre-checking client-facing material in Claude for Financial Advisors. The check covers four areas: the SEC Marketing Rule, antifraud, books-and-records and Reg BI (Regulation Best Interest). An advisor may also request a draft, which is written to the checklist's standard and then reviewed in the same way. In this Anthropic plugin the responsible skill is `/compliance`.